A token minted for one authorization server would also be valid at a second server with the same audience, so Claude Tag's **Federated agent access** gives each connected server an audience of its own. The new server's **Issuer URL** is compared with the audiences and token endpoints of servers already connected, and its token endpoint is compared instead when that field is blank. A match stops the **Connect an authorization server** dialog with "That address is already a connected authorization server's audience."